A pest control company's internal portal needs an overview screen of Claude's Slack tool sets and a detail screen for a single one. Those tool sets are Bundles in the Claude Tag API (beta, Claude Enterprise organizations only), and the Python SDK has a read method for each screen.

```python
client = anthropic.Anthropic()

bundles = client.beta.organization.claude_tag.bundles.list()

bundle = client.beta.organization.claude_tag.bundles.retrieve(
    "capp_011CZkZjLP1cWxj5EtMmdgbq"
)
```

The overview uses `list()`, which returns the organization's Bundles. The detail screen uses `retrieve()`, which takes one Bundle's `capp_` ID. Both are reads, so the Enterprise Admin API key needs `read:claude_tag`.

Every Bundle in the list has a `type` of `"bundle"`, an `id`, a `display_name`, a `description`, its `instructions` for Claude, and two timestamps, `created_at` and `updated_at`. The overview can show the name and description and use `id` as the link to the detail screen.